**Q: I've been using the litigation-legal plugin for a while, and my understanding is that `/chronology` looks up the case theory in a different place depending on the mode. Have I got that right?**

You have. Before tagging events as Key, Relevant or Background, the chronology skill in Anthropic's claude-for-legal litigation-legal plugin directs Claude to read the pivot fact and the key facts of the case. In `--matter` mode those come from the matter's `matter.md` file. In `--documents` mode they come from the `## Case theory` section of the plugin's configuration. Each event's significance tag is then assigned against those facts.